Slack, Telegram, Discord, Mastodon and Bluesky sit alongside Pinterest, Threads, Facebook, X, YouTube, LinkedIn, TikTok, Instagram and Google Business Profile in a single list of 14 publishing destinations. A user who wants to schedule or publish to any of them from a Claude chat can turn to Antwork, the marketplace plugin whose listing names all 14.